**Getting notebook pages into Claude from SharePoint**

To have Claude work with notes kept in a OneNote notebook, first export the relevant pages or sections as Word or PDF files and save them in the library where the notebook lives. The export is needed because Claude's Microsoft 365 connector can't open OneNote. Users with a work or school account will see notebooks appear when Claude searches SharePoint, yet reading them fails with a "mime type 'application/msonenote' is not allowed" error.